The notes from a three-hour curriculum workshop stop after the first hour, and Samuel, the school network's IT coordinator, has to explain why Claude's note-taker left early.

He finds the reason in the Compliance API activity feed (`GET /v1/compliance/activities`). The `meeting_assistant_updated` activity records changes in a run of the Claude Meetings assistant, and when its `action` is `ended`, the `leave_cause` field says why the assistant left. The values are `asked_to_leave`, `meeting_ended`, `meeting_idle`, `notice_not_posted`, `participants_not_verified`, `removed_by_host`, `service_ended`, `stop_requested` and `unspecified`. An excerpt:

```json
{
  "type": "meeting_assistant_updated",
  "action": "ended",
  "leave_cause": "meeting_idle"
}
```

`leave_cause` is set only when `action` is `ended`. If the assistant never got into a meeting, the action is `join_failed` and the explanation is in `join_failure_reason` instead.